**Our Claude bot is aimed at HVAC technicians and never advertises anything else. Narrow scope means non-promptable, yes?**

Narrow scope alone doesn't get you there. Claude Platform classifies offerings as promptable or non-promptable by what end customers can do, and an assistant is promptable when customers ask in their own words and receive Claude's answers as written. That holds for an assistant built for one profession, for one that covers a single field, and for one that works only over the customer's company documents.

If your technicians type questions and read Claude's replies as written, your bot is promptable. A domain assistant is non-promptable only if it answers solely from sources you control, checks each reply against them, and declines everything else.